Notes, instructions and memory are worth keeping attached when a seller researches accounts in Claude Cowork on a regular basis. The way to keep them is to take the working folder (the one holding the account files, where Claude also writes its briefs) and create a project from it. This is recommended for people who do account research regularly.